# How to Locate Code Session Data in Claude Desktop on 3P

The data of a **Code** session in Claude Desktop on third-party (3P) is spread over several places. Relative paths below are inside the app's application-data directory, which is `~/.config/Claude-3p/` on Linux, for example.

1. **Open `claude-code-sessions/` for the session record.** A record gives the session's working folder, settings, title, and sometimes a short summary.

2. **Leave the directory for the transcript.** Conversation transcripts are in Claude Code's own store, `~/.claude/projects/`.

3. **Check `scratch-workspaces/` when the user never chose a folder.** Such a session gets a private working folder there. About a week after the user deletes the session, the app removes the folder with its files. Automatic deletion of idle sessions removes folder and session together. Two cases keep a folder in place: another session still uses it, or a scheduled task runs in it. The scheduled-task case ends if automatic deletion deletes the session, and where `codeSessionRetentionDays` is set, it lasts only while the task's creation or last run falls within that period.

4. **Look in `Local Storage/` for an unsaved edit.** In Claude Desktop 19.28495.1 or later, the text of a file edited in the **Code** tab and not saved can be held there so that it survives a quit. The edit expires after 14 days and is deleted at the app's next start.

5. **Recognize the program folders.** `claude-code/` holds the Claude Code binary, `claude-code-fixed/` holds a macOS copy that Code sessions can start from, and `claude-code-vm/` holds a Linux build for Claude's virtual machine. `vm_bundles/` has a cached copy of the VM workspace bundle and the data disk for tasks' home directories inside the VM.